Two ways exist to retire an environment, a vault or a memory store on Claude Platform on AWS, and AWS IAM checks a different action for each. Sending `POST` to the item's `/archive` route, such as `/v1/memory_stores/{id}/archive`, needs the matching archive action: `ArchiveEnvironment`, `ArchiveVault` or `ArchiveMemoryStore`. A hard delete uses the `DELETE` method on the item itself, such as `DELETE /v1/vaults/{id}` or `DELETE /v1/environments/{id}`, and needs `DeleteVault`, `DeleteEnvironment` or `DeleteMemoryStore`. All six actions belong to the `aws-external-anthropic` namespace.